A successful CA upload on a Claude Enterprise MCP tunnel doesn't prove that your certificate authority (CA) meets every requirement. An intermediate CA shows the gap: it is the wrong type, yet it uploads without an error, and each request fails when the tunnel has no other CA. For that reason, follow the upload with a second step and check any server certificate that you issue from the CA.